**Designing columns for tier and speed**

A database developer is storing token records from an agent written with the TypeScript Agent SDK. He wants two constrained columns, one for the class of service a request received and one for how fast it was served, and he needs the permitted values.

Both come from `Usage`, the SDK's token usage statistics type:

```typescript
service_tier: "standard" | "priority" | "batch" | null;
speed: "standard" | "fast" | null;
```

`service_tier` is `"standard"`, `"priority"`, `"batch"` or `null`. `speed` is `"standard"`, `"fast"` or `null`. Both columns therefore have to accept nulls. The word `"standard"` appears in both lists, so merging the two fields into a single column would lose track of which one it described. `"fast"` is a `speed` value only, while `"priority"` and `"batch"` belong only to `service_tier`.